Seeing a role in the response to `GET /v1/organizations/connectors/{connector_id}/rbac_roles` is no proof that the role grants the Connector, because roles that grant it and roles that do not are listed alike, one entry each. The sequence matches what List RBAC Roles returns. If a Claude Enterprise organization has no RBAC Roles at all, it receives an empty list. This is how List Connector RBAC Roles behaves in the beta Claude Connectors API.